The FAQ of the Claude Code GitHub Action (`docs/faq.md` in anthropics/claude-code-action) has a Best Practices list with six numbered items. In order, they are: always specify permissions explicitly in the workflow file, use GitHub Secrets for API keys and never hardcode them, be specific with tool permissions by enabling only what is necessary via `claude_args`, test in a separate branch before using the action on important PRs, monitor Claude's token usage to avoid hitting API limits, and review Claude's changes carefully before merging.